**Onboarding note for an incoming MCP secondary release manager**

You have been selected as secondary release manager for a Model Context Protocol (MCP) specification release. Your role is defined by SEP-3398, the release cycle proposal accepted on 2026-10-14.

**Your term.** The Core Maintainers (CMs) choose each new secondary before planning for the following release begins. You serve this cycle as secondary and step up to primary for the next one. Should you or the primary become unavailable, the CMs run the nomination and vote again to find a replacement and record the new assignments.

**Your first milestone.** Planning starts 8 months before release and lasts until the CM review window opens at the 6-month mark. At its very start, the release managers publish the cycle's exact milestone dates and cutoff times.

**Your work.** Maintain the review queue and handoff notes with the primary, join in the rest, and learn the procedures. The primary answers for the release calendar, review scheduling, scope tracking, freeze coordination, SDK readiness, publication and communication, and that list becomes yours next cycle.

**What you do not decide.** If an author asks you to accept a SEP (a numbered MCP proposal) or to grant an exception, coordinate and escalate. That authority belongs to the roles SEP-3398 specifies.

**The retrospective.** After the first release under this process, the release managers publish a retrospective on queue wait times, readiness at soft freeze (the point where review closes), SDK beta availability, emergency changes and manager workload during the overlap between cycles. Any substantive change to the process has to go through the SEP workflow.